Among the techniques for preventing scope creep in the write-spec skill of Anthropic's product-management plugin are a review and a holding place. The review compares the spec against the original problem statement and asks, "does everything serve it?" The holding place is a "parking lot", which the skill says to create for good ideas that are not in scope.